When an agent needs to recall on Tuesday a project convention that it learned in Monday's session, it needs state that outlives a single session. In Claude Managed Agents, sessions begin with a fresh context by default, so that recall requires persistent memory. The feature that supplies it is in beta for all models, including `claude-sonnet-5-6`, `claude-opus-4-8` and `claude-fable-5-2`, with no model on which it has a different status. That feature is the memory store.